`runTools()` and `followSession(stop.signal)` are the two tasks that `Promise.all` runs together in the TypeScript tool runner pattern for Claude Managed Agents (beta). The first iterates the session tool runner and logs `call.name` when `call.isError` is true. The second is your own event loop: it sends the `user.message` and follows the stream, and `stop` is an `AbortController`. Because the runner is aborted when `followSession` returns, that function must reconnect until the turn is over.

```typescript
async function runTools() {
  for await (const call of runner) if (call.isError) console.error(`${call.name} failed`);
}
await Promise.all([runTools(), followSession(stop.signal).finally(() => runner.abort())]);
```